**We run Claude through a cloud platform and have no usage-report credential. Can I still work out where our API spend goes?**

Yes. When you can't use the Usage and Cost Analytics API, either because you lack a credential or because your traffic runs on a cloud platform its reports don't cover, estimate the cost profile by reading the code that builds your Claude API requests. Look at prompt sizes, tool schemas, loop depth, output settings and caching.

Do this reading even if you later get the reports. They measure tokens and dollars, but structural facts, such as a timestamp inserted into the system prompt or a manual pasted into every request, appear only in the code.